Finding `cannot downgrade` in a log stops a redeploy of an old self-hosted Claude Managed Agents release, and the rollback proceeds by restoring a database backup. On Kubernetes the message appears in the migration log, and you let Helm fail before turning to the restore. On Docker Compose it appears in the output of `docker compose logs`, which you run after `docker compose up --build -d` fails.